A sales director wants to know what her reps will actually see at the end of a prospecting run, so she can decide whether it suits their Monday pipeline review.

The `/apollo:prospect` skill in the Apollo plugin presents results in step 6 as a ranked table, under a heading that summarizes the ideal customer profile (ICP) being matched. Its columns are #, Name, Title, Company, Employees, Revenue, Email, Phone and ICP Fit:

```
| # | Name | Title | Company | Employees | Revenue | Email | Phone | ICP Fit |
|---|---|---|---|---|---|---|---|---|
```

ICP Fit rates how well each lead matches the profile. Below the table comes a summary in this form: "Found X leads across Y companies. Z credits consumed." Her reps get contact details, company size and credit use in one view.